**Does the part in parentheses matter for Claude on Google Cloud?**

*Our ticket just says "Claude Models on Google Cloud, add OTel for Managed Agents." Nobody wrote down which flavor. Can I ignore that detail?*

Get it clarified, because it decides the answer. Claude Models on Google Cloud (Anthropic managed) lists OpenTelemetry (OTel) tracing for Managed Agents and for the Messages API, both on all models. Claude Models on Google Cloud (Google managed) lists it for the Messages API alone, again on all models. A ticket about Messages API requests could be done on either offering. Yours asks for Managed Agents traces, so the Anthropic managed offering is the Google Cloud option where that support is listed, and changing models on the Google managed one doesn't alter that.